# Design note: storing attestation data from Security posture results

This note covers a job that saves attestations from Anthropic's Compliance API. An attestation is a statement that a person records about a security control. The job calls `GET /v1/compliance/organizations/{organization_id}/security_posture` and reads the `attestation` field of each control.

**Columns.** The object has four fields: `state`, `attested_at`, `comment` and `attested_by`. The `state` column must accept a string or null, and `attested_at` is an RFC 3339 UTC time recording when the attestation was made. The comment column needs room for 2,000 characters. The job saves the response's top-level `comments_status` beside it, because a `null` comment can mean that none was written or that `comments_status` was not `available`.

**End dates.** No column can be filled with an end date from this response, which does not carry one. The job relies on `state` to know whether the attestation applies. Where the date itself is wanted, it comes from the `review_date` of the attestation activity, if an end date was saved. The cutoff is 00:00 UTC on that date, from which point the attestation is out of effect.

**Presence and effect are separate.** A stored attestation may not be influencing the result. While it is out of effect, the control's `status` and `rating` are what they would be with no attestation, and the object has a `state` other than `in_force` or `null`. On an automatic control, an attestation is out of effect for as long as the value that the check reads differs from the value it was saved on.

**Absence is ambiguous.** The job labels a `null` attestation "not shown" and never "nobody attested". The response displays Completed and Accepted risk on manual controls and only Accepted risk on automatic ones. The omitted kinds stay `null` whether in effect or not, and the Activity Feed records them.